**Troubleshooting: a Workload Identity Federation exchange fails with `jti_reused`**

**Symptom.** A workload using Workload Identity Federation (WIF), which swaps an identity provider's JWT for a short-lived Claude API access token, fails its token exchange. The authentication history page in the Claude Console (`platform.claude.com/keys/workload-identity?tab=history`) shows the reason `jti_reused`.

**Cause.** By default, an identity token carrying a `jti` claim can be exchanged only once. The workload presented a JWT that had been exchanged before.

**If your code fetches JWTs from the identity provider.** Inspect retry loops first, as they are the usual culprit. Request a newly minted JWT for every exchange and do not resend a cached one.

**If the Anthropic SDK reads the JWT from a file.** The SDK reads `ANTHROPIC_IDENTITY_TOKEN_FILE` again at each exchange, so the file has to contain a new token ahead of every refresh. Two situations trigger the failure: a refresh finds the same unrotated token in the file, or a process restarts and presents a token it already exchanged. Rotate the file's token well within the lifetime of the minted Anthropic token, so that it stays ahead of the refresh schedule.

**If rotation cannot be made frequent enough.** As a last resort, disable `check_jti` on the federation issuer, the resource that registers your identity provider with your organization. The change takes replay protection away from every federation rule on that issuer, including rules that other workloads use.